**Is there a tool that upgrades my code to a newer Claude model?**

*I'd rather not do this by hand, and ideally I'd try it on a couple of files first.*

Use the `migrate` subcommand of the `claude-api` skill, the Claude API reference skill bundled with Claude Code. For the full codebase:

```text
/claude-api migrate this project to the latest Claude Opus model
```

A partial migration works by naming the scope in the prompt itself. This handles one directory:

```text
/claude-api migrate everything under src/ to the latest Claude Opus model
```

And this limits the work to specific files, which fits your trial run:

```text
/claude-api migrate apps/api.py and apps/worker.py to the latest Claude Opus model
```